To answer from a cached page and a fresh tool lookup at once, order the turns as user, assistant, user. This Python SDK example for the Claude Messages API uses a small function to build each result:

```python
from anthropic import Anthropic

client = Anthropic()


def result(source, title, text):
    return {
        "type": "search_result",
        "source": source,
        "title": title,
        "content": [{"type": "text", "text": text}],
        "citations": {"enabled": True},
    }


tool = {
    "name": "search_knowledge_base",
    "description": "Search the company knowledge base for information",
    "input_schema": {
        "type": "object",
        "properties": {"query": {"type": "string", "description": "The search query"}},
        "required": ["query"],
    },
}

messages = [
    {
        "role": "user",
        "content": [
            result("https://docs.company.com/shipping", "Shipping", "Orders leave the warehouse on weekdays."),
            {"type": "text", "text": "When do orders ship, and can I return them?"},
        ],
    },
    {
        "role": "assistant",
        "content": [
            {
                "type": "tool_use",
                "id": "toolu_01A09q90qw90lq917835lq9",
                "name": "search_knowledge_base",
                "input": {"query": "return policy"},
            }
        ],
    },
    {
        "role": "user",
        "content": [
            {
                "type": "tool_result",
                "tool_use_id": "toolu_01A09q90qw90lq917835lq9",
                "content": [
                    result("https://docs.company.com/returns", "Returns", "Unused items can be sent back.")
                ],
            }
        ],
    },
]

response = client.messages.create(
    model="claude-opus-5-6", max_tokens=1024, tools=[tool], messages=messages
)
```

The last turn's ID must match the tool call's ID. That `tool_result` holds only `search_result` blocks, since adding another block type returns a validation error. A single `client.messages.create` call sends everything.